While a run remains open in a Claude Managed Agents (beta) session, its workflow cannot be obtained, so the question has to wait. A client can tell when the moment has come by pairing each `workflow_run.created` with a `workflow_run.status_ended` and watching for `session.status_idle` with `end_turn`. At that point the session's agent can be asked to print the dynamic workflow it wrote for the run. The API offers no other way to read it, and the answer is billed as a paid turn like other agent work in the session.